**I'm building in Unreal Engine and want Zoom meetings inside my project. Does the Zoom plugin for Claude have anything on that, or is it web and mobile only?**

It does have Unreal material. The partner-built Zoom plugin in Anthropic's knowledge-work-plugins GitHub repository is a Claude plugin for planning, building and debugging Zoom integrations, and it includes a Meeting SDK Unreal Guide. That guide's stated scope is integrating the Unreal Engine wrapper for the Zoom Meeting SDK. The wrapper is exposed in two ways, through C++ and through Blueprint, and the guide takes in both. You can find it in the repository at `partner-built/zoom-plugin/skills/meeting-sdk/unreal/unreal.md`.